`temperature`, `top_p` and `top_k` should be left out of Claude Messages API requests. Starting with API version `2026-10-21`, a request that sends any one of the three gets a 400 error, and this holds on every model. Prompting is the recommended way to guide Claude in place of these parameters.